**If a skill and a hook already enforce a rule, deleting the similar line from CLAUDE.md is safe. Why run Claude Code evals on that?**

The overlap may be incomplete. Claude Academy's AI-native SDLC playbook illustrates this with an insurer's `claims-api` repo. A pull request drops the CLAUDE.md line against logging request or response bodies, because a skill and a hook already keep fields tagged `pii` out of logs. In the eval run, Claude Code logs the whole response. The policy script passes, since no response field is tagged `pii`, yet the free-text `next_step` field holds a customer's name and phone number. The "no response body in logs" check fails, the merge check fails with it, and the line returns to CLAUDE.md before the change merges.